**Two jobs of the `reason` field in a plugin scan result**

`reason`, inside `content_scan` in the Claude Enterprise Plugins API, serves two cases. Alongside an `assessment` of `warn` or `fail`, it holds the main concern, or `null` if the scan reported none. Alongside a `status` of `errored`, it explains why no assessment exists. In all other cases it is `null`. Concern values are written with underscores, such as `guardrail_tampering`, unless the request sends the `ce-plugins-2026-09-01` beta, which returns hyphens instead. `other` covers any remaining concern, including one newer than the published list.